A moving-company dispatch platform has a "restore last known good" button that replays a months-old snapshot of the repositories Claude may use. The team assumes outdated names will simply bounce.

They can instead grant access to the wrong code. The button calls Update Bundle Repositories in the Claude Tag API (beta, Claude Enterprise organizations only), which sets the repository lists of a Bundle, the object that grants Claude access. The API refuses a name that has since changed on GitHub, but it makes exceptions when something else has taken that name. Once accepted, a former name can grant access to a different repository from the one the snapshot meant.

Before restoring, the button should call Get Bundle Repositories, whose entries use GitHub's names at request time, and merge the snapshot with that result. Any name found only in the snapshot needs checking on GitHub before it is sent.